**Q: My assumption is that Sourcegraph picked Claude for analyzing community feedback because it was the cheapest option. Was cost the stated reason?**

No, cost is not among the reasons given. Anthropic's case study says that Sourcegraph, a code intelligence company, chose Claude for its community feedback work because of four qualities: superior output quality, comprehension, consistency and reliability. Justin Dorfman, Sourcegraph's Open Source Community Manager, gave his own impression in the study: "Claude has been an absolute game-changer. It just feels and listens better." These are the assessments of the case study and of Dorfman. The model version Dorfman named, when he spoke about Sourcegraph's next steps, was Claude 3.5 Sonnet.